Build engineer Farah has a shell wrapper that always adds `--config ./mcp.json --server myserver` when it tests MCP (Model Context Protocol) servers. She now wants to reach a server from its published description, a Server Card, and she appends `--server-card` to the same wrapper.

The MCP Inspector CLI doesn't allow that combination. A card's remote, meaning the server endpoint that it describes, replaces `--server-url` and the positional target, so `--server-card` can't be combined with either. It also can't be used with `--server`, `--config` or `--catalog`. Methods that make no connection are ruled out too: `servers/*` and `server-card/check`.

Farah should bypass the wrapper and let the card be the only thing that selects the server:

```bash
mcp-inspector --cli --server-card https://example.com/mcp/server-card --method tools/list
```

To check the card's hosting, she passes its URL as the target of `--method server-card/check` and omits the flag.